**I'm building a solver on Claude Managed Agents that takes math questions all day. Since wrong answers are costly, should each question get its own outcome with a rubric?**

No, send each question as a plain `user.message`. Outcomes in Managed Agents (beta), started with `user.define_outcome`, run an iterate, grade and revise loop meant for sessions whose job is one deliverable. A solver belongs in the other group, along with Q&A agents, support agents and conversational sessions: it answers a stream of questions or requests. For that group, skip the outcome per answer, and also skip the substitutes, namely checker agents and a re-check loop in your client code. This guidance holds however much accuracy matters, so the cost of a wrong answer doesn't change it.